**`claude_code.api_retries_exhausted`**

`claude_code.api_retries_exhausted` is an OpenTelemetry event that Claude Code logs when an API request has been attempted more than once and still fails. It is written one time for that request, not once per attempt. Claude Code emits it alongside the final `api_error` event, so the two records appear together in the backend. The condition is failure after multiple attempts, which means a request that fails after a single attempt does not meet it.